**Our team wrote skills for API conventions and error handling. I'd like my Claude Code subagent to know them from the first moment, without hunting for them mid-task. Is there a way?**

Yes. List the skill names under the `skills` field in the subagent's frontmatter:

```yaml
---
name: api-developer
description: Implement API endpoints following team conventions
skills:
  - api-conventions
  - error-handling-patterns
---

Implement API endpoints. Follow the conventions and patterns from the preloaded skills.
```

At startup, Claude Code injects the complete content of each listed skill into the subagent's context. The subagent begins with that domain knowledge and doesn't need to discover or load the skills while working. The limit is the first 32 distinct names in the list. Skills that set `disable-model-invocation: true` can't be preloaded this way.